**As an admin, can I keep `forceLoginOrgUUID` in Claude Code managed settings and also hand developers keys for our LLM gateway?**

No. Forced-login managed settings and gateway credentials (`ANTHROPIC_API_KEY`, `ANTHROPIC_AUTH_TOKEN`, or `apiKeyHelper`) cannot be combined, so you need to choose one approach.

To let gateway credentials work, remove `forceLoginMethod`, `forceLoginOrgUUID`, and `forceLoginGatewayUrl` from managed settings. That's a change the administrator must make. To keep the forced login, have each developer remove the gateway credential and sign in the way the managed settings require.

Until one of those happens, developers hit `This machine's managed settings require a first-party login`, or `Administrator policy requires a Cloud gateway sign-in` when `forceLoginMethod` is `"gateway"` or `forceLoginGatewayUrl` is also set.